Seven items are pulled from every AI Impact Assessment (AIA) so that it can be compared with the current AI policy: which use case was approved, how the AI system is described, whether it is deployed in assistive, augmentative or automated mode, what conditions were imposed, who is affected, which vendor is used, and what, if anything, must be disclosed to affected individuals. This extraction is what Claude is told to perform during a sweep by the policy-monitor skill in the ai-governance-legal plugin of anthropics/claude-for-legal.